**AI Companion events compared: Android listener and iOS delegate**

Both mobile versions of the Zoom Meeting SDK notify an app when AI Companion changes during an embedded meeting. The AI Companion reference in the partner-built Zoom plugin for Claude (part of Anthropic's knowledge-work-plugins repository) shows the same two callback names on each platform, delivered through different mechanisms.

| | Android (Java) | iOS (Swift) |
|---|---|---|
| Type to implement | `InMeetingServiceListener` | `MobileRTCMeetingServiceDelegate` |
| Form in the example | Object passed to `inMeetingService.addListener(...)` | A class that adopts the delegate |
| Active state callback | `onAICompanionActiveChanged(boolean isActive)` | `onAICompanionActiveChanged(_ isActive: Bool)` |
| Features callback | `onAICompanionFeaturesChanged()` | `onAICompanionFeaturesChanged()` |

The two callbacks carry different amounts of information. The active state callback hands over a boolean, so the app learns the new state directly. The features callback has no parameters on either platform, and both examples use it to re-check or refresh the available features.

On Android that refresh goes through `InMeetingAICompanionController`, here held in `aiController`:

```java
@Override
public void onAICompanionFeaturesChanged() {
    List<AICompanionFeature> features = aiController.getAvailableFeatures();
}
```

That Android controller also answers narrower questions. Calling `isFeatureAvailable(AICompanionFeature.SMART_SUMMARY)` checks one feature, the auto-generated meeting summary, and `isAICompanionEnabled()` says whether AI Companion is enabled for the meeting.

The iOS example puts both callbacks in one class that inherits from `NSObject`:

```swift
class MeetingDelegate: NSObject, MobileRTCMeetingServiceDelegate {
    func onAICompanionActiveChanged(_ isActive: Bool) {
        print("AI Companion active: \(isActive)")
    }

    func onAICompanionFeaturesChanged() {
        // Refresh available features
    }
}
```